A mobile developer kept editing code while fixes were being prepared, and now she wonders whether the suggested patches still fit her files. The Claude Security plugin for Claude Code checks this for her. Its script `patch_artifacts.py` validates every written patch against the user's repository with this command:

```
git apply --check
```

The validation is read-only, and the result is recorded in the `F<n>.md` note and in the `apply_check` field of `patches.jsonl`. A patch that no longer applies cleanly is reported and never dropped. The reason is that the patch was built against the recorded revision, and the working tree may simply have moved since. She can find that revision in the `base` field of `patches.jsonl`.